**How to see a week of Claude API tokens by service tier for one key (Python)**

This recipe uses the beta Usage and Cost Analytics API and the Anthropic Python SDK to total a week of tokens for one workspace and one API key in a Claude Console organization, with one row for each service tier.

1. Look up the workspace ID and the API key ID. The List Workspaces and List API Keys endpoints return them, and the Claude Console shows them too.
2. Pick the range. Timestamps follow RFC 3339 with a UTC offset. `starting_at` is included and `ending_at` is excluded, so September 1 through September 7 ends at midnight on September 8. The start must fall on or after January 1, 2026, and within the last 456 days.
3. Filter by both IDs and group by `service_tier`.

```python
import anthropic

client = anthropic.Anthropic()

rows = client.beta.organization.analytics.usage.list(
    starting_at="2026-09-01T00:00:00Z",
    ending_at="2026-09-08T00:00:00Z",
    workspace_ids=["wrkspc_01JwQvzr7rXLA5AGx3HKfFUJ"],
    api_key_ids=["apikey_01Rj2N8SVvo6BePZj99NhmiT"],
    group_by=["service_tier"],
)

for row in rows:
    print(f"{row.group.service_tier}: {row.usage.total_tokens}")
```

No time bucket is set, so each row covers the whole week.

A row with `service_tier: "priority"` counts requests served under a Priority Tier commitment. Those tokens are visible on the usage endpoint, yet they add nothing to the token cost in `amount` or `list_amount` on the cost endpoint, because the commitment covers them. The commitment fee is billed separately and does not appear in this API's data.